**Sprint Backlog: Sorting Model Upgrades for Opus 4.x and Older Sonnet Calls**

These tickets come from a search of one repository for Claude model names. Dates hold for the Claude API, Claude Platform on AWS, Claude Models on Google Cloud (Anthropic managed) and Microsoft Foundry. Amazon Bedrock and Claude Models on Google Cloud (Google managed) set their own schedules.

**Blocking: the model is retired**
- The report generator names Opus 4.1 and a batch script names Opus 4. Both models are retired. Move each to `claude-opus-5-6`.
- Three cron jobs name Sonnet 3.5, Sonnet 3.7 and Sonnet 4. All three go to `claude-sonnet-5-6`.
- The tagging worker names Haiku 3, and its fallback names Haiku 3.5. The suggested successor for both is `claude-haiku-5-5`.
- The chat widget names Sonnet 4.5, which is retired on Anthropic-operated platforms. Replace it with `claude-sonnet-5-6`. Amazon Bedrock's `bedrock-runtime` still serves Sonnet 4.5, but this widget calls the Claude API.

**Dated: the model is deprecated**
- The summarizer uses `claude-opus-4-5`. Deprecated means retiring soon, and Claude Opus 4.5 retires on 2027-01-22. Finish the move to `claude-opus-5-6` before that day.

**Closed with no change**
- Services on `claude-opus-4-6`, `claude-opus-4-7` and `claude-opus-4-8` name Opus 4.6, 4.7 and 4.8, each of which resolves straight to its own ID.
- The search assistant uses `claude-sonnet-4-6`. Sonnet 4.6 also resolves directly, unlike its neighbor Sonnet 4.5.

Every replacement in this backlog stays inside its family, and each family has a single target ID.